A developer writing a video archiver wants to hand each incoming frame to a background worker and encode it later, after the function that delivered it has finished. She asks how to hold on to the data properly.

The Zoom Video SDK for Linux uses reference counting for asynchronous use of raw data. The Zoom plugin's video-sdk/linux skill shows three calls in order. `CanAddRef()` tells her whether a reference can be taken. If so, `AddRef()` takes it before the data is queued for processing. `Release()` gives it back once processing is done.

```cpp
if (data->CanAddRef()) {
    data->AddRef();
    // Queue for processing
    data->Release(); // When done
}
```

The comment on the last call matters: `Release()` belongs at the point where the work has finished. The pattern fits the skill's advice to keep heavy operations out of callbacks, which run on the SDK's internal threads.